A backend developer doubts that a tool for reviewing documents would suit his task, which is checking whether the docstrings and comments in his module are any good. The document-critique template in the playground plugin, found in Anthropic's claude-plugins-official GitHub repository, lists his task among five example use cases for its approve/reject/comment review page. Code comment review covers docstring quality and inline comment usefulness. SKILL.md review looks at skill definition quality, completeness and clarity. README critique covers documentation quality, missing sections and unclear explanations. Spec review deals with requirements clarity, missing edge cases and ambiguity. Proposal feedback addresses structure, argumentation and missing context. These five are examples, and the template is also meant for any text that needs structured feedback.